A development coordinator pastes a feature-length thriller into a general chatbot, asks for a summary, and gets back a flat recap that misses why the ending lands. Anthropic's case study on Jumpcut, maker of the Claude-powered script analysis product ScriptSense, names this gap. It says standard LLM summaries fall short of capturing the nuance and subtext in a screenplay of 100+ pages. Over that length a reader often meets multiple storylines, flashbacks and changing points of view. The story is woven together by lines of dialogue, scene and action descriptions, and transitions. According to the case study, these small details are what elevate an award-winning screenplay above the rest, and a standard summary falls short of capturing them.